Once Seedance starts generating a UGC (user-generated content) video, the look of the clip has already been fixed by the reference image it was given. Any care about keeping a real-selfie aesthetic therefore has to be taken one step earlier, when `nano-banana-2` produces that image. For this reason the QuickDesign skill in anthropics/claude-plugins-community attaches its rule of editing the avatar instead of regenerating it to the image stage and not to the Seedance stage.